**Q: I could swear that editing `--append-system-prompt` used to apply immediately when I continued a Claude Code conversation. Now it sticks to the first version. Did something change?**

Your memory matches older releases. Recording means Claude Code saves the system prompt built on a conversation's first request and reuses it until compaction. Before v2.1.265, passing any of the system prompt flags, such as `--system-prompt` or `--append-system-prompt`, switched recording off. To keep it on in those versions, you had to add `--system-prompt-snapshot on` as well.

From v2.1.265, the flags no longer disable recording, so by default their text is recorded, and changed text waits for compaction or a new conversation. To get per-request rebuilds back, turn the snapshot off:

```bash
claude --continue --append-system-prompt "Draft rules" --system-prompt-snapshot off
```